**Q: I want our nightly batch of replayed Claude conversations to error out loudly whenever we've tampered with earlier turns. Will the Message Batches API do that by default?**

No. Preserved thinking, on models such as Claude Mythos 5.2, checks each `thinking` block's `signature` against the conversation that precedes it, and a behavior field taking `drop_block` or `error` decides what a mismatch does. As long as that field is unset, the Message Batches API never fails an item on this check. It drops the failing blocks or, on some models, can let them through, and it sends no diagnosis header either way. A batch that completes cleanly therefore doesn't prove that your histories were unedited. To make mismatched items fail, set the field to `"error"` explicitly.